Revoking your organization's encryption key on Claude Enterprise leaves some search data unlocked. Consider a project file that was indexed a month before the key took effect and that nobody has changed since. Its indexed content is still encrypted with Anthropic's key, and it remains there until an update or a deletion occurs. Under customer-managed encryption keys (CMEK), such data belongs to the search indexes from before key setup.